# Letter to a New Teammate on the Support Bot

Welcome. You will own the conversation store, so here is what it must do for the Claude API's preserved thinking, under which every `thinking` block we replay is verified against the conversation that came before it.

Our store multiplexes many chats, and the session key is what keeps them apart. If a key collides and a block from one chat is replayed in another, the API's diagnosis depends on length. A long conversation reports `foreign_prefix` with kind `unrelated`. A short one reports `multiple` / `system_and_tools_changed`, which looks like a re-rendered prompt and tool list and can send you hunting in the wrong module. Comparing consecutive requests won't produce a pair diff for this bug, because the stray block comes from a different conversation. The repair is in the session keying.

Please also resist tidying `role: "system"` messages out of saved transcripts. When we append one mid-conversation, it becomes part of the history, and it has to be persisted with everything else and replayed verbatim. Regenerating one in place, or losing several (replaying a sub-agent's transcript without them is the classic way), is diagnosed as `system_block_rerendered` / `system_blocks_stripped`. Our comparison script, `prefix_diff.py`, prints `messages[i] (system) changed` or `removed` for these.

One case is not ours to fix. You may meet a dropped thinking block or a 400 that carries no pattern, on a pair of requests where nothing we sent differs: the diff is empty and the digests match. That isn't a bug in our harness. Take the request id and report it to Anthropic.